**`CLAUDE_CODE_DISABLE_1M_CONTEXT` in Claude Code**

`CLAUDE_CODE_DISABLE_1M_CONTEXT=1` keeps the context window at 200K in Claude Code. It matters from version 2.1.287, which changed Opus 4.7+ and Fable to use a 1M context window by default on Bedrock, Vertex, Foundry and the Claude apps gateway. With that change, the `[1m]` suffix is no longer needed to get the larger window on those four platforms.

```
CLAUDE_CODE_DISABLE_1M_CONTEXT=1
```